"Share and unshare chats" is an article in the Consumers collection of the Anthropic Privacy Center (privacy.claude.com). It covers two actions open to Claude consumer users, meaning people on the Free, Pro and Max plans: sharing a chat, and unsharing a chat. The title pairs the two, so the same article serves a user looking for either action.